**Would it be sloppy to match tool names case-insensitively when running tool calls from Claude Sonnet 5.5?**

It's a recommended way to handle a known quirk, with one condition. Claude Sonnet 5.5 occasionally calls a declared tool by a name that differs only in letter case, such as `bash` when you declared `Bash`. Your harness, the code that executes the model's tool calls, doesn't have to treat this as fatal. It can accept the call as long as the match is unambiguous.

So if ignoring case points to exactly one declared tool, run it. If you'd rather not accept the call, return a `tool_result` with `is_error: true` that states the exact expected name.